Four people at a small agency each want an interactive page for a different job. Hana is choosing type and color, Lev is building a query, Amara is mapping what a new hire still needs to learn, and Tom is reviewing edits to a proposal. They wonder whether one tool has a starting point for all of them.

The Playground plugin for Claude Code does. Its playground skill builds playgrounds, which are self-contained HTML explorers with controls, a live preview and a prompt to copy, and it includes four templates for common playground types:

- `design-playground` for visual design decisions, which suits Hana
- `data-explorer` for data and query building, which suits Lev
- `concept-map` for learning and exploration, which suits Amara
- `document-critique` for document review, which suits Tom